**How to set up a run comparable with Anthropic's Terminal-Bench 3 measurement**

Terminal-Bench 3 is a public benchmark of 74 tasks for agents that work in a terminal. To compare your own results with Anthropic's runs of August 27 to 28, 2026, match these conditions.

1. **Version and platform.** Use Terminal-Bench version 3.0 on Claude Managed Agents, at `high` effort.
2. **Tools.** Replace the platform's built-in tools with two custom ones, a shell and a file editor, executed by the evaluation harness inside each task's own container.
3. **Network.** Withhold general internet access. Anthropic's containers reached an internal package mirror, a short list of download sites including GitHub and the Python Package Index, and a few sites particular to some tasks. Eight tasks had no network.
4. **Time.** Multiply each task's limit by 2.5. That produced limits from 75 minutes to 20 hours, with 5 hours for the median task.
5. **Memory.** Triple what each task specifies. The range was 6 GiB to 96 GiB, with extra for the 12 tasks that run helper services.
6. **Scoring.** Run each model twice and report the raw pass rate over its 148 attempts. Expect noise, because single runs swung by 5 to 11 points.
7. **Pricing.** Price each request from its usage record at list prices with the 5-minute cache lifetime.

For reference, Claude Opus 4.7, Claude Opus 4.8, and Claude Opus 5 each spent $8 to $15 USD per task under these conditions. Track how attempts end as well: Claude Opus 4.7 stopped at its output cap in 11 of 148.

Do not set the resulting scores beside the public Terminal-Bench leaderboard or the Terminal-Bench 4.0 results in the Claude Opus 5.5 system card. The system card's results come from Claude Code at `max` effort.